**Q: I'm rebuilding the car insurance chatbot from Anthropic's Claude customer support guide. Which inputs does its quoting tool take, and can any be skipped?**

The tool is named `get_quote` and takes five parameters, all of them required. Two are strings: `make` and `model`, which identify the vehicle. Three are integers: `year` (the year the vehicle was manufactured), `mileage` (the mileage on the vehicle) and `driver_age` (the age of the primary driver). Its `input_schema`, the part of a Claude API tool definition that describes arguments, lists them all:

```python
"required": ["make", "model", "year", "mileage", "driver_age"],
```

The tool's `description` reads: "Calculate the insurance quote based on user input. Returned value is per month premium." Note that the `model` parameter here means the vehicle model. It is separate from the Claude model, `claude-opus-5-6`, that the Python example calls.